Building on Claude Managed Agents (beta) without one particular sub-feature does not change the HIPAA answer, because the ineligibility extends to all Managed Agents sub-features. That includes the one that stores per-user credentials for third-party services and lets sessions reference them through `vault_ids`. This feature, vaults, is listed as not eligible for HIPAA.